An architect at an insurance company looks after two aging systems. One is written in COBOL, and the company wants it moved to Java. The other is a large Java application that still runs on version 8. He wants to see examples that resemble his own problems, in both kind and size.

Both cases appear in "Modernizing Legacy Code with Claude Code," an on-demand webinar from Anthropic. Its live demos of Claude Code on real codebases include a COBOL-to-Java migration, which moves code from one language to another. They also include an upgrade from Java 8 to Java 17 on a codebase of roughly 500,000 lines. The architect can compare the first demo with his COBOL system and the second with his Java application. Anthropic's Applied AI and Claude Code teams run the demos.